**When a cost code is missing from a tag key's predefined list**

Some project tag keys in Claude Enterprise, the categories used to label claude.ai projects, accept only listed values; they show `allow_any_value: false`. If the code you need is absent, put it on the list before tagging a project. In Python, the beta Admin API call takes the tag key's ID rather than its name: `client.beta.organization.apps.project_tag_keys.values.create("tkey_011CApj74oBi3YEPAowfXi4W", value="CC-4410")`. The reply shows the value as it stands on the list:

```json
{
  "type": "project_tag_value",
  "project_tag_key_id": "tkey_011CApj74oBi3YEPAowfXi4W",
  "value": "CC-4410",
  "created_at": "2026-12-01T17:15:42Z",
  "archived_at": null
}
```